# Timeline: Moving Older Open Work onto a Page in Claude for Manufacturing

Some plants using the Claude for Manufacturing plugin have open-work blocks stored in older memory, either `CLAUDE.local.md` in Claude Code or project memory in Cowork. The rules in `shared/replies.md` lay out how that work reaches the `Open work: <company>` page, one of three private artifact pages alongside `Plant setup: <company>` and `Plant rates: <company>`.

**Start of the run.** From the task's folder, not the plugin's (the script refuses that), the skill runs:

```
python3 -I <this skill's folder>/../../shared/scripts/plant_setup.py find
```

Its `setup_page_first` step comes before anything else and brings in whichever pages exist, using `Artifact` in Claude Code or `mcp__claude-artifacts__*` in Cowork. If a setup or rates page has only an older `.md` file instead of the `.txt`, that file is read.

**No Open work page found.** The skill reads the older block. A pasted table, and then a question, come later in the search order.

**The skill's next write.** The block is moved with:

```
migrate --from <that file> --company <company>
```

The skill publishes, checks `saved`, and says: *"Moved your open RFQs and supplier tracker to your Open work page. The old copy in [where] is untouched; you can delete it."* It never deletes the old copy or keeps writing to it. A line whose intake file cannot be found keeps `file: missing`, and the RFQ is requested when the work resumes.

**Later runs.** The page is now found first, through `install --kind work`, with the blocks at `work_path`.

**Close-out.** An RFQ that is quoted, declined or withdrawn, or a sourcing event decided and closed by the buyer, moves to `## Closed` as `- <reference> | <state> <close date>`.

**Ninety days after close-out.** The files belonging to that closed line are dropped.